A Verified developer tier on a Claude marketplace plugin means that Anthropic has verified the identity of the developer behind it. One plugin that carries this tier sits in both the Marketing category and the APIs category and is made by HireOtto: HireOtto Marketing Skills.